**Q: Budgeting a move from Opus 5 to Fable 5.2. Is everything more expensive? We use caching and fast mode.**

Not everything. Per million tokens, Claude Fable 5.2 costs $8 USD for input and $40 USD for output, up from $5 and $25 on Claude Opus 5. Prompt cache reads get cheaper, at $0.20 per million tokens on Claude Fable 5.2 against $0.50 on Claude Opus 5.

Fast mode (`speed: "fast"`) has its own rates. Claude Fable 5.2 in fast mode is $16 per million input tokens and $80 per million output tokens, while Claude Opus 5 in fast mode is $10 and $50. On the Claude API, Claude Mythos 5.2 in fast mode matches the Claude Fable 5.2 prices of $16 and $80.